**I've always believed an API key alone is enough for Claude. A colleague says my personal key, which is scoped to the organization, needs something extra in PHP. Who's right?**

Your colleague is. When the Anthropic PHP SDK is used with a personal or service account API key that is scoped to the organization, you must also set the workspace ID. It goes in the `anthropic-workspace-id` request header, and the SDK has a per-request option for selecting a workspace.

The condition is the type and scope of the key: the requirement applies to personal and service account keys scoped to the organization. API keys are also not the only way to authenticate, since Workload Identity Federation is among the other options.